**Decision guide: does AI Fluency for Small Businesses fit your need?**

AI Fluency for Small Businesses is a Claude Academy course. Compare your situation with the cases below to see which part of it answers your need.

*You want a structured approach to research.* The course uses a framework called the 4D Framework, along with its loops, and research is one of three areas to which it applies them.

*Your work centers on business data.* This is the second application area for the 4D Framework and its loops.

*You are thinking about routine tasks.* Everyday workflows are the third area where the course applies the framework.

*You are considering rules for how your business uses AI.* Guidance on AI use policies is included in the course.

*You want to show someone that you finished.* Passing the final quiz adds a completion badge to your account. You can view the badge there and share a verifiable link.

*You are wondering how long the assessment takes.* The final quiz is listed as a 5-minute activity. That figure describes the quiz alone and is not the length of the course.

A shop owner who wants help with both business data and an AI use policy, for example, finds the two subjects in this one course.